**Q: I heard Anthropic shipped some changes in early 2025 to help API developers use fewer tokens. What was in that release?**

On March 13, 2025, Anthropic announced a set of token-saving updates to the Anthropic API for Claude 3.7 Sonnet. Three were the main items: cache-aware rate limits, simpler prompt caching, and token-efficient tool use. The announcement also introduced a new `text_editor` tool for making targeted edits to documents and code. Anthropic said that, taken together, the updates would let developers process more requests within their existing rate limits and reduce costs, with only minimal code changes. According to Anthropic, the features were available that same day to all Anthropic API customers.